Refactoring, bug fixes and added docstrings all alter files, and each alteration deserves a check that the code still behaves as expected. Running tests is one way to get that confirmation. For applications that let Claude modify files with the text editor tool in the Claude API (`str_replace_based_edit_tool`), this follow-up is a recommended practice known as verifying changes.